At a mid-sized publishing company, engineers have added plugin catalogs to Claude Code from all over the internet. Ingrid, the platform lead, keeps a wiki page of approved ones, but nothing makes anyone follow it.

Claude Code's `strictKnownMarketplaces` setting turns that page into a rule. It is an allowlist that restricts which plugin marketplace sources users in the organization can add and install plugins from. The value is an array of marketplace source objects, and the key is managed-only, so Ingrid puts it in the organization's `managed-settings.json`:

```json
{
  "strictKnownMarketplaces": [
    { "source": "github", "repo": "acme-corp/approved-plugins" }
  ]
}
```

The check is not limited to the moment someone adds a marketplace. Claude Code enforces the allowlist on marketplace add and also on plugin install, update, refresh, and auto-update.